The technical lead at a small publisher has crammed sorting, drafting and editing into one enormous request to Claude, and she suspects the job should be split into steps. She is unsure how to arrange them. The "Agents and workflows" module of the Claude Academy course "Claude with Google Cloud's Vertex AI" is the relevant one. After its opening lesson, three lessons cover workflow patterns: Parallelization workflows, Chaining workflows and Routing workflows. It then turns to Agents and tools and to Environment inspection. The lesson Workflows vs agents, which sets the two approaches side by side, comes last before the quiz on agents and workflows. This is the final topic module, and the course's final assessment quiz follows it.